**Is there a perfect chunk size?**

A linguistics graduate student, Temperance, has learned that language models such as Claude read text in chunks. For her seminar she wants to cite the settled answer on how large those chunks should be and how many different ones a model should know.

No settled answer exists yet. The chunks, each paired with a numerical ID, are tokens, and the set of unique token IDs that a tokenizer can produce is called its *vocabulary*. Choosing the just-right token size and vocabulary size remains a matter of exploration and research.

What she can report is common practice: most public tokenizers aim for a middle ground, with one token per word or subword. That sits between one token per character, which is slow and expensive to process, and one token per whole word, which demands a huge vocabulary.